**Shouldn't I kill a compromised MCP tunnel stack the moment I suspect something?**

*My instinct is to shut our Claude Enterprise tunnel stack down first and let the Owner archive the tunnel whenever they get to it.*

Reverse that order. The Owner archives the tunnel first, and you stop the stack as soon as that is done, not before. If your stack goes down while the tunnel is still unarchived, an attacker's tunnel client could be the only one left connected.

While waiting, save the logs, spending 1 minute at most. Once the Owner confirms the archive, run the stop commands immediately in each cluster and host. Expect those commands to cut any open calls.